Onboarding businesses and workers, configuring benefits and creating embeddable component links are stated uses of the Check payroll server in the Claude marketplace. Its creation tools name matching objects. Companies appear in `create_company` and `create_company_group`, contractors in `create_contractor`, and bank accounts in `create_bank_account`. Benefits have `create_benefit` and `create_company_benefit`. Also listed are `create_communication`, `create_company_provided_document` and `create_component`.